**A conversation about an expensive run**

Priya had just watched a background workflow run in Claude Managed Agents finish cataloguing a large set of product manuals, and the cost was higher than she wanted. She asked Tomas whether to rewrite the system prompt or change the model first.

"Neither yet," Tomas said. "With dynamic workflows, the agent writes the workflow. Have you read the one it wrote?"

She had not. She had only confirmed that the agent's configuration contained the setting that turns the feature on:

```
multiagent: {type: "multiagent_20261001", workflows: {type: "enabled"}}
```

Tomas explained that this setting lets the agent run many agents in phases, and that a separate line in the system prompt says when a run should start. Neither one shows how the agent organized this particular job. Whether the goal is a cheaper run, a faster run or a better one, reading the written workflow comes before any edit.

Priya then asked how her application could follow a run's progress. Tomas pointed her to the `workflow_run.*` events, which are how Managed Agents reports on workflow runs.

Her last question concerned the team's cataloguing skill, which she had planned to upload. It was already committed to their GitHub repository. Tomas asked where it was stored, and she found it under `tools/.claude/skills`. He told her that uploading is unnecessary when skills are loaded from the codebase, but that discovery uses the `.claude/skills` directory at the repository root and happens at session start. Priya moved the skill to the root directory, read the workflow, and started a new session for the next test.